Prefect is a plugin listed in the Claude marketplace under the tagline "Inspect Prefect workflows." It connects Claude to Prefect Cloud so that workflows there can be inspected. The hosted tools that come with the plugin are read-only, which means they look at information in Prefect Cloud rather than change it.